Port 8000 is where the Claude Agent SDK research agent from Anthropic's claude-cookbooks repository accepts requests once its local Docker server has been started in hybrid mode with `docker compose up --build`. A developer who wants to confirm that the server is alive sends a plain request to that port on localhost:

```bash
curl http://localhost:8000/health
```

The path being requested is the agent image's health endpoint, `/health`.